**Q: I tried a wildcard name in the `skills` option to turn everything on and got an error. How do I enable every skill?**

Pass `'all'`:

```ts
{ skills: 'all' }
```

Version 0.3.221 of the Claude Agent SDK for TypeScript tightened validation of the `skills` option. Wildcard-form names are rejected with a clear error, and so are malformed names, meaning those that contain delimiters or control characters. Your error came from the wildcard rule.

If you want only some skills, give their plain names, free of delimiters, control characters and wildcards. When the goal is every skill, `skills: 'all'` is the supported form.